**Developer tier of Backlog MCP Server**

The Backlog MCP Server listing in the Claude marketplace carries the developer tier "Verified". The marketplace explains the tier this way: "Verified plugins come from developers whose identity Anthropic has verified." For Backlog MCP Server, the plugin that connects Claude to Nulab's Backlog platform, the label therefore means that Anthropic has verified the identity of the developer behind it.